`error.name` on an `agent.stream` span of the Claude for M365 add-in is set when a main-conversation model call fails, and it holds the exception class name. Two values have specific meanings. `APIUserAbortError` means that the user stopped the call. `Aborted` means that the add-in abandoned the call itself: to retry it, because the conversation was reset, or because the task pane closed or reloaded. These spans go to a custom OpenTelemetry collector, which is available to Claude Enterprise organizations and to direct-provider deployments on Amazon Bedrock, Google Cloud Vertex AI, Microsoft Foundry, or an LLM gateway.